**Briefing: status and provenance of the nextflow-development skill**

**What it is.** The nextflow-development skill is one of the analysis skills in the bio-research plugin, kept in Anthropic's knowledge-work-plugins repository on GitHub. It runs nf-core bioinformatics pipelines on local or public sequencing data and is aimed at bench scientists and researchers without specialized bioinformatics training.

**Maturity.** By its own disclaimer, the skill is "a prototype example" that demonstrates how nf-core pipelines can be integrated into Claude Code for automated analysis workflows. The current implementation covers rnaseq, sarek and atacseq. Those three serve as a foundation from which the community can expand support to the full set of nf-core pipelines.

**Accuracy.** The disclaimer states that Anthropic does not guarantee that bioinformatics outputs are accurate. Users should apply standard practices for validating computational analyses.

**Relationship to nf-core.** Although the skill runs nf-core pipelines, the integration has no official endorsement from the nf-core community and no affiliation with it.

**Licenses.** The skill names three pieces of underlying software, each on different terms:

- The nf-core pipelines carry the MIT License (https://nf-co.re/about).
- Nextflow, which runs the pipelines, carries the Apache License, Version 2.0 (https://www.nextflow.io/about-us.html).
- The NCBI SRA Toolkit is in the public domain (https://github.com/ncbi/sra-tools/blob/master/LICENSE).